Putting something on screen in Claude Code, such as a pane with tabs and buttons, rules out three of the four options you might compare. An MCP server supplies tools, a skill supplies instructions, and a settings hook runs a shell command, HTTP request, or prompt on an event, but none of them draws in the interface. That leaves the mod, a plugin whose functions run inside Claude Code.